A seed supplier's engineer types `sudo rm -r data` to clear the leftover keys of a retired Claude connection, then notices that her shell is sitting in the germination tracker's folder, which has a `data` directory of its own.

To delete the credentials of a removed Docker Compose install of a Claude Enterprise MCP tunnel, give the full path of its `data/` directory. The full path protects other directories with that name:

```bash
sudo rm -r /path/to/mcp-tunnel/data
```

Substitute the real location of the departing install's deployment directory, and run this for the departing install only. Deleting the directory keeps a new install from using the same certificate authority (CA) again. If this host was the first host and the CA was moved to another one, check that the CA is on the new first host before deleting.